A newly connected Slack workspace no longer stays on the model that happened to be the default on connection; it tracks the current default model. In Slack replies, Claude's bordered cards for details, tables and plans switched from a narrow width to wide rendering by default. The Claude Code 2.1.282 changelog lists both changes under Claude Tag.